**A strict enum that crashes on a Claude API refusal**

A handler that maps every refusal to a fixed list of reasons can break in two ways on the Claude API. It may meet a reason string it has never seen, or it may find no reason at all because the refusal fits no named category. The field involved is `stop_details.category`, and code that reads it should accept unfamiliar values and `null`. In the uncategorized case `stop_details.explanation` is `null` too, and neither field gets filled in afterward. Pattern matching on `explanation` is no substitute: that text is for showing to people, never for parsing.